# Questions and Answers on Returns and Obstacles in The 2026 State of AI Agents Report

*Did organizations say AI agents were paying off?*

Most did. In the survey that Anthropic and the research firm Material conducted in late 2025, 80% reported that their agent investments were already producing measurable economic returns. Anthropic described this as actual ROI (return on investment) rather than projected value or pilot results. Beyond those 8 in 10, another 1 in 10 expected agents to deliver more economic impact in the future.

*Where in software work did agents save time?*

Organizations reported that agents freed up more time across the entire development lifecycle. The figure for planning and ideation was 58%, while code generation, documentation, testing and review each stood at 59%.

*What did Anthropic see as the main question for leaders in 2026?*

According to the report, the question was not whether to adopt AI agents but how to scale them strategically.

*Which obstacles came with scaling?*

The report cited three from the survey. Integration challenges led at 46%, data quality requirements followed at 42%, and change management needs came to 39%.

*Does the move to agents change what organizations need from models?*

Anthropic argued that it does. The shift toward automated workflows and multi-step agentic systems, in its view, calls for models that are secure when handling proprietary data, compliant with industry regulations, and robust against adversarial attacks like jailbreaks.